To stop later versions of a plugin from going live by themselves in Anthropic's directory, switch auto-publish off. Relying on the plugin's current publish setting isn't enough, since Anthropic can change it. The developer portal at claude.ai/directory/manage has two places for the switch. For a plugin already submitted, use **Publish new versions automatically** on its **Settings** tab. During submission, the toggle sits on the **Review and submit** step and is called **Auto-publish passing versions**.